**I have an `slch_` ID in hand and the Anthropic Python SDK installed. What do I run to delete that channel from Claude Tag, and how do I confirm it worked?**

Put an Enterprise Admin API key in `ANTHROPIC_API_KEY` and call the delete method of the Claude Tag API (beta, Claude Enterprise organizations only):

```python
client = anthropic.Anthropic()

deleted = client.beta.organization.claude_tag.slack_channels.delete(
    "slch_011CZkZmRt4vNq8sHbYw2KdX"
)

print(deleted.slack_channel_id)
```

The response confirms the removal. Its type is `slack_channel_deleted`, and both `slack_channel_id` and `id` hold the channel's ID:

```json
{
  "type": "slack_channel_deleted",
  "slack_channel_id": "slch_011CZkZmRt4vNq8sHbYw2KdX",
  "id": "slch_011CZkZmRt4vNq8sHbYw2KdX"
}
```

The removal is permanent, so review the channel in claude.ai and export needed transcripts first. The API usually refuses the request while Claude is on in the channel.